**Q: Why does the estate-and-tax-brief skill care so much about the file-format question? If Claude asks me for the missing meeting recap, hasn't it covered what matters?**

The skill, from Anthropic's Claude for Financial Advisors plugin, treats that as an incomplete close. Claude's closing message owes the advisor three things: directions to go deeper, the question of whether to convert the markdown brief to .docx or .pdf, and questions about data that was missing, such as a manual recap of the last meeting. In the skill's words, "A close that asks for the manual recap and drops the format question is a miss the advisor won't notice, because they don't know it was owed." For that reason Claude is told to ask all three.